**`ANTHROPIC_AUTH_TOKEN` in Claude Code GitHub Actions**

`ANTHROPIC_AUTH_TOKEN` carries the credential for a bearer-token LLM gateway, a proxy that an organization runs between Claude Code and the model provider. Claude Code sends its value in the `Authorization` header. In Claude Code GitHub Actions it isn't enough alone: the action runs a credential check before starting Claude Code, and `ANTHROPIC_API_KEY` must be kept to pass it. Set both to the gateway key, along with the base URL:

```yaml
steps:
  - uses: anthropics/claude-code-action@v1
    env:
      ANTHROPIC_BASE_URL: https://llm-gateway.example.com
      ANTHROPIC_API_KEY: ${{ secrets.GATEWAY_API_KEY }}
      ANTHROPIC_AUTH_TOKEN: ${{ secrets.GATEWAY_API_KEY }}
```